**Does an agent's geo pin survive a per-session model change?**

It does not survive by default. In the Claude Managed Agents beta, a session can replace the agent's model by using the `agent_with_overrides` form of the `agent` field with a `model` override. If that override says nothing about geography, the pin set on the agent is cleared for the session being created. If the override does state a value, that value is the one applied. Preserving or changing the pin therefore means including the `inference_geo` key in the `model` override object, whose shape is `{id, speed?, effort?, inference_geo?}`.